**`allowedAdminConsoleOrgUUIDs` and interactive terminal sessions**

`allowedAdminConsoleOrgUUIDs` lists organization IDs in a computer's managed settings. In an interactive terminal session of Claude Code 2.1.337 or later, the server-managed settings of an organization outside the list apply in place of the computer's managed settings, for example its hooks and deny rules. Claude Code asks the developer first only if those settings hold something that needs approval, such as hooks or environment variables, that the developer hasn't accepted before. MCP servers defined in those settings don't load.